**Moving Claude from your work mailbox to your personal one**

Suppose Claude is connected to your company's Microsoft account and you now want it to use your Outlook.com account, or the reverse. The two can't be connected together. Disconnect the current account first, then connect again with the other one. This is how account switching works for the Microsoft 365 connector on the Free, Pro, Max, and Ultra plans, which are the plans that allow a personal Microsoft account.